**The session agent's lists as a ceiling for `predefined_agents`**

Agents named in `predefined_agents` (within `subagents`) may define their own domain lists for `web_search` and `web_fetch`, yet those lists work in one direction only. In a Claude Managed Agents (beta) multiagent session, they can narrow what a tool reaches and can never widen it. The reason lies in how lists combine: `allowed_domains` lists must all cover a host, and `blocked_domains` lists add together. A host that the session's agent does not permit therefore stays unreachable, whatever the listed agent's definition says.